To show how well each part of an AI-generated brand guideline is supported, sections can be graded High, Medium or Low confidence. Rules for giving those grades and for reading them come from the confidence scoring methodology, which belongs to the guideline-generation skill of the Brand Voice plugin. Tribe AI built that plugin for Claude Cowork, and its files are published in the GitHub repository anthropics/knowledge-work-plugins.